A sales coordinator is handling a reorder of a housing whose routing is already on file at the current drawing revision. She hopes that with no modelling needed, the price can follow straight away without another stop for the estimator.

Half of that holds. The `rfq-to-quote` skill in Anthropic's Claude for Manufacturing plugin skips step 7, the design step that builds an internal model in Autodesk Fusion, for any line with a current-revision routing. The estimator can still ask for the model as a cross-check. The approval stop stays, though: "Skipping step 7 never skips step 8." Step 8 is Gate 3, where the estimator confirms what the line will be priced from. For her housing, Claude is told to show the operation list and the tolerance reading, and to wait for the estimator's yes or a recorded override.